**Partial completion in Deny Connector Request**

Deny Connector Request, the Claude API call `POST /v1/organizations/connector_requests/{directory_connector_id}/deny`, denies the members waiting on a directory connector in steps, and each step takes effect on its own. A `503` response therefore means that the call may have stopped part of the way. Members it already denied stay denied, and repeating the call finishes the work. The endpoint is part of the beta Connectors API (header `anthropic-beta: ce-connectors-2026-09-16`), offered to Claude Enterprise organizations only and not to Claude Platform (Claude Console) organizations or those with HIPAA readiness enabled.